**`hillclimb` from Claude Opus 5 to Claude Sonnet 5: a narrow pass**

A `hillclimb` search (an evaluation-driven command in the Claude API skill) ran on tau2-bench retail on September 6, 2026, with caching on. It began at Claude Opus 5, default effort: $0.142 USD per task and 76.0% passed. It ended at Claude Sonnet 5 with `low` effort and one cost-neutral prompt edit: $0.055 USD and 74.3% on 57 held-out tasks, 61% cheaper. The quality margin was thin. The confirmed score cleared the preset 2-point band by just 0.14 of a task and missed the 43-of-57 floor that the search had registered.